One identity in a SQL-drafting assistant for analytics agencies can reach several workspaces, and the code never says which to use. A reviewer flags it, since the company offers Enterprise Frontier Safeguards (EFS) and a Messages API request through the wrong workspace can succeed without EFS.

On Claude Platform, the fix depends on the credential. If the service uses Workload Identity Federation and its federation rule covers more than one workspace, it sets `workspace_id` in the federation token exchange. If it holds a credential for more than one workspace, it chooses the workspace with the `anthropic-workspace-id` header.

The reviewer also asks about an older job that uses a Developer API key for one workspace. There, the key's scope sets the workspace, so the thing to verify is that the key is scoped to the intended one.